**I thought any git project would give my Claude Code status line a repo name and a worktree name. In my local repo both are missing. Why?**

Being inside git isn't sufficient for either one. In the JSON that Claude Code passes to a status line command, `workspace.repo` (with `host`, `owner` and `name`) is included only when you are in a git repository that has an `origin` remote configured, because the values are parsed from that remote. A local repository with no `origin` doesn't get it.

`workspace.git_worktree` has its own condition: the current directory must be inside a linked git worktree, the kind created with `git worktree add`. In the main working tree it is absent.

```bash
jq -r '.workspace.repo.name // empty'
```